**No stepping-stone installs on the way to the current release**

Moving from 0.17.0 to 0.20.0 of self-hosted Claude Managed Agents takes one upgrade, with no install of 0.18.0 or any other version along the way. The same is true for every release older than 0.20.0, all of which should be upgraded, whether they run under Docker Compose or Kubernetes. To learn your starting point, read the number in the file name of the package that you installed from, which is the `.tar.gz` release archive.